**Workspace retention settings: note the value, then write `0`**

`dispatcher.retentionDays` in each sandbox values file and `CMA_SANDBOX_WORKSPACE_KEEP` in `.env` both need attention before sandboxes start after a self-hosted Claude Managed Agents database restore. Note your usual value if you set one, then set `0` in the files of the release you're starting, even where the line is absent:

```
CMA_SANDBOX_WORKSPACE_KEEP=0
```

Skipping this can cost idle sessions their `/workspace` at the start. An exported variable overrides `.env`, so note the exported value instead and unset it in the terminal that starts the stack.